**Q: `role_ids` came back as `null` on an RBAC group. Means no roles, right?**

Not necessarily. In the Claude API's `RBACGroup` object, `role_ids` is either an array of strings or `null`, and the two cases mean different things. An empty list says the group has no RBAC Roles attached. `null` says that role data was temporarily unavailable when the response was produced, so it tells you nothing about which roles the group has.

Retry to find out whether the group truly has an empty list or has role IDs. Code that treats `null` as an empty array could wrongly conclude that a group has no roles. This applies to the RBAC Groups API, which only Claude Enterprise organizations can use.